**Picking the environment variable for an Anthropic SDK tracing change**

Four changes to the Anthropic SDK's OpenTelemetry behavior have an environment variable. To stop emitting spans, set `ANTHROPIC_OPEN_TELEMETRY=false`. To record prompts and Claude's responses, set `ANTHROPIC_OPEN_TELEMETRY_TRACES_CONTENT_MODE=content`. A different per-span content limit comes from `ANTHROPIC_OPEN_TELEMETRY_TRACES_MAX_CONTENT_BYTES`. Dropping the trace context and baggage headers from requests, an option in every SDK except C#, takes `ANTHROPIC_OPEN_TELEMETRY_PROPAGATION=false`. Check the client's construction code first, since the whole set is overridden once the code passes the client an `open_telemetry` option.